Five to 15 minutes is how long most reports take, and 45 minutes is the upper end, reached only by more complex investigations. Anthropic gave these figures on May 1, 2025 and described the work involved as something that would typically require hours of manual research. The five to 45 minute range applies to the reports that Claude produces with advanced Research.